**Memo to a new teammate: timing rules for Claude Managed Agents sessions**

You asked why our Python service builds a new session for some requests and edits the existing one for others. Each kind of change has its own moment.

*At creation only.* Vaults, which a session references for MCP credentials, go into `vault_ids` when we create the session. You will find `vault_ids` among the SDK's update parameters too, but the API refuses it with "Not yet supported". If a session will need a vault later, attach it at the start.

*While the session is `idle`.* That is the status required for changing tools or MCP servers. To include a server, the `tools` array gets an `mcp_toolset` entry and the `mcp_servers` array gets an entry of the same name:

```python
client.beta.sessions.update(
    session.id,
    agent={
        "tools": existing_tools + [
            {"type": "mcp_toolset", "mcp_server_name": "linear"},
        ],
        "mcp_servers": existing_servers + [
            {"type": "url", "name": "linear", "url": "https://mcp.linear.app/sse"},
        ],
    },
)
```

Here `existing_tools` and `existing_servers` are the lists from a `GET` of the session. Both arrays overwrite what was there, so they must carry everything the session keeps, including `default_config`, `configs` and `permission_policy` values. Losing those resets the policy to `always_allow` and switches the web tools on.

A `running` session has to be interrupted first. Be careful when async tools are in use: the agent may be shown as `running` while it only waits for a call, and the interrupt ends that work.

*Between turns.* Extra system-level context goes in as a `system.message` event. It is appended, and the configured `system` field does not change.